A sales engineer at a sheet metal fabricator forwards a customer's drawing that shows no revision letter. The cover email adds that the flange design will change soon. He wants to know how both loose ends get tracked before anyone quotes.

In the Claude for Manufacturing plugin, the `customer-inquiry-intake` skill reads requests for quote and keeps two registers: a missing register for what was never stated, and an ambiguous register for what was stated more than once. It tells Claude that an absent drawing revision and a change the customer says is coming both go on the missing register, and both are also raised as questions to the customer.

A missing register entry gives the field, why it matters and where it should have come from. The questions are drafted as sendable email text, and the estimator sends them. Claude sends nothing to the customer.